For two afternoons in a row, a wedding-planning assistant has returned errors on some of its Claude calls, and the developer is drafting a help request without knowing who should receive it. The app calls Claude in Amazon Bedrock through the `bedrock-mantle` endpoint, so the request goes to AWS Support or to the company's AWS account team.

The request should contain two things: the AWS account ID and the `request-id` from each API response that failed. If ten calls failed, the developer lists all ten `request-id` values.

AWS Support is also the contact if the app needs to send more requests each minute. AWS enforces requests-per-minute (RPM) limits on the Bedrock side, and AWS Support handles adjustments to them.